**`fail_on`, `scheduled_fail_on` and `suggest_patches` in the Claude Security GitHub Action**

`fail_on` sets which findings fail a Claude Security GitHub Action job: `confident-high`, `high`, `medium`, `any` or `never`, with `high` as the default. `scheduled_fail_on` does the same for scheduled and manual runs and follows `fail_on` by default. `suggest_patches` defaults to `true`. The value `false` leaves out suggested fixes, and `later` leaves them to a second job. That job receives the first job's output `report` in its own `report` input, then drafts and posts only the fixes.

```yaml
        with:
          fail_on: high
          suggest_patches: later
```